**How do I turn on video and audio with the Zoom Video SDK on macOS? Do I pass something to the join call?**

In the Zoom plugin's macOS Session Join Pattern (part of the `video-sdk` skill in anthropics/knowledge-work-plugins), the join call takes only `sessionName`, `userName` and `token`. Media is started separately, after `videoSDK.joinSession`, through two helper objects on the SDK, `videoHelper` and `audioHelper`:

```swift
try videoSDK.videoHelper.startVideo()
try videoSDK.audioHelper.startAudio()
```

Video is started first and audio second, and these are the last two lines of the Swift function. Each is called with `try` and no arguments. A note attached to the example says to keep media start and stop tied to session callbacks.